**`timeout` on background Bash and PowerShell commands**

`timeout`, a parameter of the Bash and PowerShell tools in the Claude Agent SDK for TypeScript, started applying to `run_in_background` commands in version 0.3.285. Before that version it was ignored for them. The default for a background command is 30 minutes and the maximum is 2 hours. When a command is stopped at that limit, the `stopped` task notification says why.